# How to become a release manager in the Model Context Protocol project

Releases of the Model Context Protocol (MCP) are run by a primary and a secondary release manager. Both are chosen from the project's Maintainers, the stewards of named areas such as an SDK, a tool or a documentation area.

1. **Hold Maintainer status.** Release managers are drawn from that group.
2. **Put yourself forward.** Maintainers may nominate themselves for either role.
3. **Win the vote.** You are selected when more than half of the Core Maintainers vote in favor. Lead Maintainers are part of the voting group, and emeritus members are not.
4. **Serve as secondary.** In this role you help maintain the review queue for Specification Enhancement Proposals (SEPs) and the handoff notes, and you prepare to lead the next cycle.
5. **Move up to primary.** The secondary becomes the primary release manager for the following release. Core Maintainers select a new secondary before planning for that release starts. One exception applies: the primary release managers for the first release need not have served as secondary.

As primary, you coordinate six things: the release calendar, SEP review scheduling, soft and hard freezes, SDK readiness, release publication and release communications.

Coordinating a release does not include deciding its contents. Core Maintainers accept or reject SEPs, and any change after hard freeze needs their approval. When you are blocked, you can escalate the decision to them. They are also responsible for making sure you have the access and resources the work requires, and they invite release managers to Core Maintainer meetings.